Legacy ZDR arrangements sit at the base of the Claude Platform path where a vendor's customers (end customers) apply to Anthropic for zero data retention (ZDR). The arrangement supplies ZDR, and it must be held by the organization that serves end customers. Two other pieces build on it: the Platform Zero Data Retention terms extend ZDR to the Covered Models they cover, and Anthropic's approval sets which end customers can use ZDR on those models. A vendor whose serving organization has no such arrangement asks its account team.